An analyst at a grocery price-comparison app hears that Claude safety data will soon land in the company's Google Cloud bucket, and she sketches a dashboard that would read those files.

The dashboard can't be built on that data. Customer-owned storage, part of Enterprise Frontier Safeguards (beta), keeps a workspace's Sealed Safety Data in a bucket in your own cloud account, and Google Cloud Storage is one place that bucket can be. Owning the bucket doesn't make the contents readable, because your team can't read Sealed Safety Data.

The feature fits when the goal is for the data to sit in the company's account. If that is still the goal, the setup runs in three parts: check the Google Cloud organization policies, create and test the bucket, and use it in a workspace.